**Q: We have several workspaces in our Anthropic organization. When a workload gets a token through Workload Identity Federation, whose bill and rate limits does it hit?**

Look at the federation rule's `workspace_id`. That `wrkspc_...` ID names the workspace whose quota, billing, and rate limits apply to tokens minted under the rule. Two conditions come with it: the workspace has to belong to the same organization, and the service account that the rule targets has to be a member of that workspace.

The alternative is the Boolean `applies_to_all_workspaces`. Setting it to `true` enables the rule in every workspace in the organization, with no single workspace named. Creating a rule requires one of the two fields. For a rule enabled in all workspaces, the token exchange request to `POST /v1/oauth/token` must send its own `workspace_id`.